# Worked Example: Three Sample Requests to Parallel Search

The marketplace listing for Parallel Search, a plugin for Claude, offers three prompts to try. Each one lines up with a use that the listing describes.

**Checking a claim.** The first prompt reads: "Find the original study behind the claim that it takes 66 days to form a habit. What did the researchers actually measure?" The listing says the plugin can fact-check claims and find sources, and this request asks for both.

**Comparing sources.** The second prompt is: "Compare the free plans for Notion and Asana. How many guests does each allow? Cite both pricing pages." Reading specific pages and comparing sources side by side are among the abilities the listing gives the plugin, together with searching the web.

**Quoting an official page.** The third prompt says: "Find the latest stable Python release. Quote the release date and link to the official announcement." It asks for an exact quotation, which resembles another listed use, extracting quotes from API docs.

Beyond these samples, the listing suggests Parallel for company research and image search, and it says users can get deep research reports with citations to original sources. Access differs by feature. Search, Fetch, Decisions and fast image search run without a Parallel account, within usage limits, whereas Research, advanced image search and monitoring need sign-in. Tool availability also varies by account and client.